For slide management and content editing in Microsoft PowerPoint on macOS, Claude has six tools whose names state their jobs. Adding and removing slides correspond to `add_slide` and `delete_slide`, and getting a slide's content corresponds to `get_slide_content`. Titles, text and images correspond to `set_slide_title`, `add_text_to_slide` and `insert_image`. The extension that supplies these six is PowerPoint (By Anthropic), listed in the Claude marketplace.